Staying on the fallback model is a way to control spend on Claude Platform after a refusal. The fallback model is the one that answered a request that the first model declined. Once a fallback has happened, send the conversation's later turns to that model. Doing so saves an attempt that would likely be declined again. The tradeoff is that the first model isn't used for those turns.